An online shop runs an agent that tidies product listings overnight. Approving every step by hand is too slow, and letting everything run unchecked makes the team uneasy. The developer would accept an automatic reviewer but worries that each check adds to the bill.

In Claude Managed Agents (beta), the `auto` permission policy is the recommended choice for most tools. A permission policy controls which tool calls can run, and under `auto` the server determines whether to allow a call, deny it, or ask you. On Anthropic-hosted Claude Managed Agents, the checks that `auto` performs aren't billed.

This Python `tools` entry applies it to the whole agent toolset:

```python
{
    "type": "agent_toolset_20260401",
    "default_config": {
        "permission_policy": {"type": "auto"},
    },
}
```

One limit matters: `auto` can run a call without approval, so tools that need a person's approval each time take `always_ask`.